An engineering director wants his product's users to hand off big, loosely defined jobs that take a long time, and he asks what a company that already did this relied on. Notion integrated Claude Managed Agents, Anthropic's suite of composable APIs for building and deploying cloud-hosted agents at scale. Eric Liu, Product Manager at Notion, named three capabilities in Anthropic's case study: it can handle long-running sessions, manage memory, and deliver high-quality outputs over time. Notion's stated goal, per Liu, is to be the best place for teams to work with agents and get things done, and the integration was meant to make that possible. He also described what users get: they can now delegate open-ended, complex tasks, "everything from coding to generating slides and spreadsheets, without ever leaving Notion."